While debugging odd replies in a solar installer's Slack workspace, a developer plans to pull Claude's plugins out one at a time by script, then restore each after testing. The plan assumes every removal is reversible.

With a Claude Tag Bundle, that assumption can fail. A Bundle gives Claude tools in attached Slack channels and workspaces, and the Claude Tag API (beta, Claude Enterprise organizations only) removes a plugin when an update leaves its ID out of `plugin_ids`. The API cannot add some removed plugins back, for example a plugin that is limited to a group of members. Organizations with restricted changes, a category that includes ones storing data outside the US, might be unable to add any plugin back.

Before dropping an ID, she should check whether the plugin is limited to a group and whether her organization has restricted changes.